**Required, recommended and optional inputs to Binder Gauntlet, compared**

Binder Gauntlet, the Claude Code skill from Anthropic's `anthropics/life-sciences` marketplace for designing and checking de novo miniprotein binders, sorts its inputs into three levels.

| Input | Format | Level |
|---|---|---|
| Target domain sequence and boundaries | UniProt accession and residue range; FASTA | Required |
| Experimental structures containing the domain | mmCIF or PDB files from the Protein Data Bank | Required |
| `TOOLS.md` | Markdown, one page | Required |
| Reference panel of positives and negatives | FASTA, each sequence with its public source | Recommended |
| Multiple-sequence alignment for the target | a3m | Recommended |
| Counter-target | Same as the target | Optional |
| What you already know | A few sentences in the prompt | Optional |

Among the required inputs, the guide says to settle the target sequence first. Every score uses this chain, so it should be the exact construct that would be expressed for an assay. `TOOLS.md` states where the GPU work runs and how to call each tool.

The alignment is recommended because some structure predictors score the target side better with one. It should be built in advance with the predictor's own tools. It applies only to the target, since the binder side is always a designed sequence with no alignment.

The two optional inputs carry different kinds of information. A counter-target is a close homologue that the binder should not bind. It is worth supplying if selectivity matters, and candidates are then refolded against both proteins. Prior knowledge is plain prose. It can name the surface that matters biologically, the epitopes that existing molecules cover, any length or composition limits from the expression system, and the intended format, which may be a bare binder, an Fc fusion or a tracer.